A scientist on a novel drug discovery team wants to know how often two kinds of cells turn up close together in tumor tissue, and has been measuring distances on screenshots. With the Owkin connector in Claude, Owkin's Pathology Explorer already computes this for H&E slides from TCGA. The feature is `average_co_occurrence_{cell_type}_{cell_type2}_rad_20.0um`, the average co-occurrence of the nuclei of the two cell types within a radius of 20 micrometers. It is provided only for a selection of biologically relevant cell-cell interactions. A second metric, `tils_diffusivity`, quantifies the diffusivity of tumor-infiltrating lymphocytes (TILs) for the slide. The scientist can ask Claude for either value on the slides of interest in place of measuring by hand. The integration is for Research Use Only.